**The SDK browser toolset doesn't mask local paths**

The browser toolset, in beta in the Python and TypeScript SDKs, leaves local paths as your driver wrote them in four kinds of text:

- A member's error text
- The line returned by an action such as `left_click`
- A failed download's error
- A dismissed dialog's message

Here a driver is your subclass of `BetaAbstractBrowserToolset20260801`, and a member is one of its browser actions.